**Q: I turned on async tools for a deployment in the Anthropic Terraform provider. To switch them off again I can just delete the line, can't I?**

Deleting it won't turn them off, because removing `async_tools` from `anthropic_beta_deployment` keeps the current value. Write the off state explicitly:

```hcl
async_tools = { disabled = {} }
```

The attribute was added in version 0.2.0 (2026-12-15). With `async_tools = { enabled = {} }`, the agent can keep working and respond to messages while its tool calls run. The default of `{ disabled = {} }` applies to a new deployment, so leaving the attribute out yields off for a fresh deployment but changes nothing on one where it is already enabled.